**"Summarize up to here" in Claude Code's Rewind menu**

"Summarize up to here" was an option added to the Rewind menu in Claude Code 2.1.141, released May 13, 2026. Choosing it compressed the earlier context of the conversation. The recent turns were not compressed along with it; they were kept intact.